**Q: I installed a Claude Code plugin from a marketplace folder on my own disk. Now `claude plugin eval formatter@my-marketplace` says it "cannot be evaluated where sessions load it". What does that mean?**

That refusal appears when you give `claude plugin eval` the name of a plugin installed from a marketplace you added from a local path, and no Claude Code session could load the plugin from that marketplace right now. The command stops with exit code 1. The message begins like this:

```text
Error: formatter@my-marketplace cannot be evaluated where sessions load it: no session could load it now. Its marketplace is a folder whose catalog could not be read, or lists it no more.
```

Read the sentence after `no session could load it now.`, since it names what failed. Here, the marketplace folder's catalog is unreadable or no longer lists the plugin.